**How do I get the `ant` CLI to talk to Amazon Bedrock instead of the regular Claude API?**

Give it a Bedrock region. `ant`, the official Claude Platform CLI, reads the region from the `ANTHROPIC_BEDROCK_REGION` environment variable or the `--bedrock-region` flag. It then sends requests to Amazon Bedrock in that region and signs them with your AWS credentials:

```sh
export ANTHROPIC_BEDROCK_REGION=us-east-1
ant beta:bedrock:agents list
```

Two conditions affect this. Other credentials, such as `ANTHROPIC_API_KEY`, take precedence over the Bedrock setting, so run `ant auth status` to confirm which ones are in use. And if `AWS_BEARER_TOKEN_BEDROCK` is set, the CLI sends that value as a bearer token instead of signing the request.